Project plumbing and application code come from different places in the usual C# setup for the Claude API. Command-line tooling supplies the project file and the package reference for the Anthropic C# SDK, while the developer writes only the calling code. In order, the steps are `dotnet new console`, then `dotnet add package Anthropic`, then editing `Program.cs`, and finally `dotnet run` to execute it.

```bash
dotnet new console              # creates the console project and its .csproj
dotnet add package Anthropic    # adds the SDK package reference
dotnet run                      # run after editing Program.cs
```